**Q: Notion synced blocks: how do I tell the original from a copy?**

Look at `synced_from`. In the Notion API reference from the notion-api skill of Anthropic's claude-tag-plugins repository, the `synced_block` type has the payload `{synced_from: null | {block_id}, children?}`. When `synced_from` is `null`, the block is the original. When it is an object with a `block_id`, the block is a reference to the original. As with every Notion block, the payload sits under a key named after the block's `type`. An original looks like this:

```json
{"type": "synced_block", "synced_block": {"synced_from": null}}
```

A reference looks like this:

```json
{"type": "synced_block", "synced_block": {"synced_from": {"block_id": "..."}}}
```